The Bull case in the `dcf-model` skill, Anthropic's discounted cash flow (DCF) model builder in the financial-services repository, is defined by five assumptions. Revenue growth is optimistic, at the high end of projections. Margin expansion is significant. A reduced risk premium produces a lower weighted average cost of capital (WACC). Terminal growth is higher, in the range of 3.5-5.0%. Capital expenditure (CapEx) intensity is reduced. Bear and Base are the other two cases in the framework.